Hand-writing a schema for each tool has become tedious for the developer of a beekeeping-supplies shop, whose Go backend lets Claude email customers when hives are back in stock. He keeps the schema and the Go type in separate places, and they drift apart.

The beta tool runner in the Claude API Go SDK generates the schema from struct tags. For a `send_email` tool, the input type is:

```go
type SendEmailInput struct {
    To string `json:"to" jsonschema:"required"`
}
```

The `json:"to"` tag gives the field its name, and `jsonschema:"required"` marks it as required in the schema that `toolrunner.NewBetaToolFromJSONSchema` generates. The handler passed to that function has the signature `func(ctx context.Context, input SendEmailInput) (anthropic.BetaToolResultBlockParamContentUnion, error)` and reads the recipient as `input.To`. If the shop wants to approve recipients, that check goes at the start of the handler, before the email is sent.